**Reference passage: the `YUVRawDataI420` frame object**

Raw video capture in the Zoom Video SDK on Windows centers on one class. As the partner-built Zoom plugin in anthropics/knowledge-work-plugins summarizes the workflow, an application subscribes through `GetVideoPipe()->subscribe(resolution, delegate)`, receives frames in `onRawDataFrameReceived()`, and then writes the Y/U/V buffers to a file or converts them to RGB. The frame handed to that callback is a `YUVRawDataI420*`, and its eleven listed methods fall into three groups.

*Pixel data.* I420 is a planar format, meaning that the components are stored in separate planes. `GetYBuffer()` returns the Y plane, which carries luminance. `GetUBuffer()` and `GetVBuffer()` return the U and V planes, which carry chrominance. All three return `char*`. `GetBufferLen()` reports the total buffer size as an `unsigned int`.

*Metadata.* `GetStreamWidth()` and `GetStreamHeight()` give the frame's width and height, each as an `unsigned int`. `GetRotation()` also returns an `unsigned int`, with a value of 0, 90, 180 or 270. `GetTimeStamp()` returns the frame timestamp as an `unsigned long long`.

*Reference counting.* Three methods govern how long a frame is held. `CanAddRef()` returns a `bool` that says whether a reference can be added. `AddRef()` adds the reference and also returns a `bool`. `Release()` gives the reference up, and it returns an `int` rather than a `bool`.

| Group | Methods | Return type |
|---|---|---|
| Planes | `GetYBuffer()`, `GetUBuffer()`, `GetVBuffer()` | `char*` |
| Sizes and rotation | `GetBufferLen()`, `GetStreamWidth()`, `GetStreamHeight()`, `GetRotation()` | `unsigned int` |
| Time | `GetTimeStamp()` | `unsigned long long` |
| References | `CanAddRef()`, `AddRef()` | `bool` |
| References | `Release()` | `int` |